Some agent projects can start without the whole infrastructure stack. Quick results with low security and compliance risks can come from scheduled tasks in Claude.ai or simple workflows and agents. Work over static documents suits one of Anthropic's agentic products, such as Claude Code. A tool-free task made of one model call has no environment to isolate, so a short script plus a spreadsheet of inputs and expected outputs suffices. A use case whose worth is undecided also doesn't require everything up front. Anthropic sets out these cases in "Don't let infrastructure slow down your agent build."